A birdwatching app turns spoken sightings into database rows. Its developer guaranteed a structured result by requiring a call to a `log_sighting` tool on every request. After a switch to Claude Fable 5.1, each of those requests comes back as a 400 error.

The cause is the `tool_choice` parameter, which governs how tools get picked. From their September 1, 2026 launch, Claude Fable 5.1 and Claude Mythos 5.1 did not support the types `any` and `tool`, and requests using either returned a 400 error. The types `auto` and `none` were unchanged.

The fix is to change the type to `auto` so that `log_sighting` stays available. The app's real need is a row that matches its schema, and strict tool use or structured outputs provide that guarantee of schema-conformant tool inputs on both models.